**I'm new to the command line. My Managed Agents stream URL with `event_deltas[]=agent.message` misbehaves when I paste it into a terminal. What am I doing wrong?**

The square brackets are the likely cause. In a shell, bare `[]` is a glob pattern, which is filename-matching syntax, so the shell treats part of your URL as something to expand. The `event_deltas[]` query parameter, which enables live previews of assistant text on a Claude Managed Agents stream, has those brackets in its name.

There are two fixes. Put the URL in quotes, or percent-encode the brackets as `%5B%5D`. Shown on the path and query portion:

```
'/v1/sessions/{id}/events/stream?event_deltas[]=agent.message'
/v1/sessions/{id}/events/stream?event_deltas%5B%5D=agent.message
```

Replace `{id}` with your session's ID.